Chess coaches using a game-review console see a jumble of raw event dumps, when all they want is the agent's commentary on each move.

A Claude Managed Agents stream carries many event types, and the agent's replies are the `agent.message` ones. Each has a `content` array of blocks. In PHP, a `match` on `$event->type` picks these events out, and `array_walk` prints the text of every block whose type is `text`. The `default => null` arm lets all other event types pass without output.

```php
// $stream comes from $client->beta->sessions->events->streamStream(...)
foreach ($stream as $event) {
    match ($event->type) {
        'agent.message' => array_walk(
            $event->content,
            static fn($block) => $block->type === 'text' ? print($block->text) : null,
        ),
        default => null,
    };
}
```

This snippet handles display only. The console's full loop also answers paused tool calls and breaks on a `session.status_idle` event whose stop reason is not `requires_action`.